Cloning a repository into an Anthropic-hosted environment needs GitHub, and so does opening a pull request from the session running there. The Claude Code feature bound by these two requirements is the cloud session, where the work happens in a cloud VM that starts from a fresh clone of your repo. When weighing it against Remote Control for a long task, count GitHub as the thing the cloud option relies on.